**Skipping hook logic when a plugin is unconfigured or disabled**

So that a Claude Code hook does nothing in projects where its plugin is unconfigured or switched off, the bash script makes two checks before applying any other setting. After defining the state file path, it tests `if [[ ! -f "$STATE_FILE" ]]` and runs `exit 0` at once when the file is absent. Next it parses the frontmatter and runs `exit 0` unless `enabled` equals `"true"`. Settings such as `strict_mode` come into play afterwards. Anthropic's `plugin-settings` skill describes this sequence and ships a full version as `examples/read-settings-hook.sh`.